A publishing company runs six Claude-powered tools in six workspaces, two of them on Legacy ZDR (ZDR stands for Zero Data Retention). The developer of the manuscript-editing tool wants to try a new data arrangement, but colleagues fear that one click will alter everybody's setup and propose opening a second organization as a sandbox.

On Claude Platform that workaround isn't needed. Enterprise Frontier Safeguards (EFS), the beta offering under which Anthropic doesn't retain prompts and responses and Sealed Safety Data goes to customer-owned storage, is turned on one workspace at a time. It doesn't have to be enabled for the whole organization. The developer turns it on for the manuscript workspace alone, and the other five stay as they were, including the two on Legacy ZDR.